**Overnight job on Claude Managed Agents, raw HTTP. How do I make sure it can't burn more than $25?**

Give the session a `budget` when you create it. Managed Agents is in beta, so the request carries the `anthropic-beta: managed-agents-2026-04-01` header:

```bash
curl -X POST https://api.anthropic.com/v1/sessions \
  -H "Content-Type: application/json" \
  -H "x-api-key: $ANTHROPIC_API_KEY" \
  -H "anthropic-version: 2026-10-21" \
  -H "anthropic-beta: managed-agents-2026-04-01" \
  -d '{
    "agent": { "type": "agent", "id": "agent_abc123" },
    "environment_id": "env_abc123",
    "async_tools": { "type": "enabled" },
    "budget": {
      "type": "limit",
      "max_list_cost": { "amount": "2500", "currency": "USD" }
    }
  }'
```

That is a hard cap of $25.00. `amount` is an integer string counted in cents, which is why the value reads `"2500"`. Spend is measured at list prices, and the budget has to be part of this creation request.